**`slack_channel_enabled` error**

`slack_channel_enabled` is the `error.details.error_code` that the beta Claude Tag API returns, with HTTP 400, when it refuses a Remove Slack Channel request:

```
DELETE /v1/organizations/claude_tag/slack_channels/{id}
```

The refusal happens while `enabled` resolves to `true` for the channel, meaning the value that a read with `include_inherited=true` returns. The fix is to set `enabled` to `false` on the channel before removing it. The check exists to stop a channel that is in use from being removed by mistake.